An EFS-to-ZDR move, in which a customer on Claude Platform leaves Enterprise Frontier Safeguards (EFS) for zero data retention (ZDR), consists of rerouting traffic alone. The platform leaves the eligibility mark on the customer's user profile, since the same mark covers ZDR. It sends the customer's requests through the workspace for ZDR traffic, except where the rules for stopping ZDR apply, and each request continues to carry the customer's user profile ID.